**`model_not_budgetable`**

`model_not_budgetable` is the failure that `sessions.create` returns in Claude Managed Agents (beta header `managed-agents-2026-04-01`) when a request includes a `budget`, the session's spend cap, but the session can run a model that has no public list price. Budgets track token cost at public list prices, and the requirement covers every model the session can run. A single unpriced model is enough to make creation fail.